**Checklist: taking over an eval that someone else built**

A developer who inherits an eval for a Claude API application should verify it before the first full paid pass. These four checks concern the reference (gold) answers and what the scores built on them can mean.

- [ ] **Grade the references.** Pass some gold answers through the grader as if a model had produced them. Each case needs at least one that passes. If results show a case at 0% for every variant, suspect the case first, because such a case is broken more often than it is hard.

- [ ] **Redo ten answers.** Pick ten cases and work out the expected answers independently of the stored labels. Do this for well-known benchmarks too, as meaningful label error is routine in them. Incorrect labels limit the accuracy that can be measured, for reasons unrelated to the model.

- [ ] **Score a baseline that does no work.** Try a no-op, or a baseline that always returns the majority class. A result well above chance signals an annotation artifact: a surface cue, such as keywords, option order or question length, that allows a good score with the task unsolved. The eval is then partly measuring that cue.

- [ ] **Match the scoring method to model-made references.** Where the references were produced by a model, a rubric or a pairwise judge is a better choice than similarity to the reference. Otherwise, have a human verify a sample of them first. One arrangement is excluded entirely: model A's outputs serving as gold in a comparison of model A with model B.